Stop-on-first-failure execution handles Claude API tool calls that have ordering dependencies. The application runs the `tool_use` blocks from one response one after another and halts as soon as a call fails. Every call left unexecuted still receives a `tool_result` with `is_error: true`:

```json
{
  "type": "tool_result",
  "tool_use_id": "toolu_02",
  "is_error": true,
  "content": "Not executed: the preceding write_file call failed."
}
```

The approach is optional for tools in general. The computer use tool and the browser use tool require it, and each defines the exact text to return for skipped calls.